**`stop_reason: "refusal"` on the final response of a fallback chain**

When a Claude API request uses the beta `fallbacks` parameter, a final `stop_reason` of `"refusal"` means that the whole chain refused: the requested model, such as Claude Fable 5.2, and the fallback too. A fallback model is able to decline on its own account, so opting in does not promise an answer. Read the field after each call:

```bash
echo "$response" | jq -r '.stop_reason'
```